An IT developer at a bakery franchise drafts a paragraph for every manager to paste into the box where they tell Claude how to behave in general. It's full of store codes and supplier names. A manager who also belongs to a culinary school's Claude organization asks whether the text would follow her there.

It would. Cowork **Global instructions** and the **Instructions for Claude** section of Personal preferences are set at the account level and shared across all of a user's organizations. On Claude Enterprise with customer-managed encryption keys (CMEK), where the franchise's own key encrypts its Claude data, these two settings stay under Anthropic's key.

Account data for users in the organization is outside the CMEK key as well, including names, email addresses, profile pictures, and device names. The developer trims the paragraph to tone and formatting preferences.